A paralegal has written a fix for one of the legal workflow plugins she uses and wants to send it upstream, but first she wants to read the terms that govern what she hands over. Those terms are in the file CLA.md in the GitHub repository anthropics/claude-for-legal. The file holds the Individual Contributor License Agreement, version 2.2, for the Claude for Legal project. The project is owned and managed by Anthropic, PBC, and the agreement refers to Anthropic, PBC as the "Company" throughout. When she reads a clause granting a license to "the Company," the party meant is Anthropic, PBC, and "the Project" means Claude for Legal.